The recipe organizer that Claude built for a line cook works well, yet a few things bother him. The headings feel heavy, there are too few dishes, and he would sort by cooking station instead of by cuisine. He assumes he has to rewrite his whole request and begin again.

He doesn't. Once Claude has built an interactive app, the same conversation stays open for follow-up prompts that refine, expand or explore the result further. He can ask Claude to adjust the styling, add more content or change how the categories work. Three short messages would cover his list: "Make the headings lighter," "Add twenty more dishes," and "Group the recipes by station, such as grill, sauté and pastry."